**How to get from a contracts folder to a disclosure schedule with the corporate-legal plugin**

These steps combine skills from the corporate-legal plugin in Anthropic's claude-for-legal repository, following the relationships that the `tabular-review` skill describes.

1. **Start with `tabular-review`.** The skill extracts data points into a grid with a row for each document. It presents itself as the in-house choice for any bulk review within its reach and recommends being run first. With an existing schema file, which defines the columns, the command looks like this:

```
/corporate-legal:tabular-review --schema .review-schema.yaml --docs ./vdr/02-Contracts/
```

2. **Hand off what is left.** Documents that the in-house run cannot handle are the residue. The skill's advice is to send that residue to Luminance or Kira by way of the `ai-tool-handoff` skill.

3. **Check the safeguards on the grid.** The output should have the work-product header. Each cell should show a source citation or a flagged state, such as `needs_review`. The summary should say outright that verification is required.

4. **Verify before building on the table.** The summary's reminder covers this case: verification is required before the review informs a rep, a schedule or a memo.

5. **Pass the grid to `material-contract-schedule`.** This skill has a narrower job, which is to build one particular table, the disclosure schedule. It can consume the `tabular-review` output directly, since a disclosure schedule amounts to a tabular review that has been filtered and reformatted.